**Q: I return thinking blocks faithfully and never touch old turns. Can a Claude Fable 5.2 conversation still lose its reasoning?**

Yes, in two situations. The first is a model switch. If a router or fallback moves the conversation to Claude Fable 5, that model can't read Claude Fable 5.2's `thinking` blocks. The API drops them, the request succeeds, and Claude Fable 5 runs without them.

The second is an account switch. When you replay a stored conversation through a different account, the API drops the Claude Fable 5.2 thinking blocks that another account produced. Avoid that by replaying each conversation through the account that produced it, or through an account linked to it.